# Troubleshooting: streamed tool input is broken, incomplete or late

These entries cover fine-grained tool streaming on the Claude API, the mode enabled by setting `eager_input_streaming` to `true` on a user-defined tool in a streaming request.

**Symptom: the accumulated input fails to parse as JSON.**
This is possible by design. The API neither buffers nor validates the tool's input before sending it, so partial or invalid JSON can reach your client. Gather the fragments into one string and guard the parse so that a failure is handled.

**Symptom: a parameter ends halfway through.**
Look at the stop reason, the value that says why the response ended. A response that stops with `max_tokens` can cut a parameter off midway and leave the input incomplete.

**Symptom: a strict tool's input shows up in big pieces, or only at the end.**
Strict tool input can arrive in larger parts, or all at once when the call finishes. Enabling fine-grained streaming does not prevent this.

**Symptom: a strict tool call's block never closed.**
The block for a strict tool call can remain open with truncated input. Execute the tool only if the stop reason is `tool_use`, and leave the open block out of your next request.

**Symptom: the request is rejected when computer use or browser use is included.**
Check for the `fine-grained-tool-streaming-2025-05-14` beta header. The API refuses any request that carries this header together with a computer use or browser use toolset entry. Drop the header, then set `eager_input_streaming` on the user-defined tools that should stream their input unbuffered.